**Green ticks on steps that may not have finished**

Hana's progress tracker for a Claude Managed Agents (beta) data-migration session puts a green tick on each stage as soon as it closes. One day a run stopped early, yet its last stage still showed a tick.

A workflow run is background work that the session's agent starts, and its plan moves through phases. On the session event stream, `workflow_run.phase_started` marks the plan entering a phase. The phase ended event, `BetaManagedAgentsWorkflowRunPhaseEndedEvent`, is emitted when the plan leaves the phase or when the run's end closes it. There is one for every `workflow_run.phase_started`, and it comes before the run's `workflow_run.status_ended`.

The phase ended event does not say whether the plan finished the phase's work or why it left. Hana can rely on every started phase being closed, but her label should read "closed" and not "succeeded".